**Setting up the `claude-api` skill outside Claude Code**

Teams that use an environment other than Claude Code can still give Claude the `claude-api` skill, the open-source Agent Skill with reference material for the Messages API and Claude Managed Agents (beta). The requirement is that the environment supports Agent Skills. Claude Code users can skip installation, since the skill is bundled there.

**Step 1: Install from the Anthropic skills repository.**

```bash
npx skills add https://github.com/anthropics/skills --skill claude-api
```

**Step 2: Know which imports activate it.** A Python project triggers the skill with this line:

```python
import anthropic
```

In TypeScript or JavaScript the equivalent trigger is an import of `@anthropic-ai/sdk`. Imports of other AI SDKs, such as OpenAI's, leave the skill inactive.

**Step 3: Try a migration subcommand.** Two are available for Messages API code. Running `/claude-api migrate` guides an upgrade to a newer Claude model one step at a time and points out breaking changes and behavior shifts. Running `/claude-api preserved-thinking-migration` targets a narrower problem: edits to conversation history that invalidate `thinking` blocks, which it locates, measures, and repairs.

**Step 4: Switch to Claude Code for user profiles.** A product that passes Claude through to its own end customers can create user profiles for them and attribute each request to the right one. The subcommand that makes those code changes, `/claude-api user-profiles`, is part of the skill bundled with the latest version of Claude Code, so plan to run that job from an updated Claude Code installation.